**Q: Reviewing a pull request: the author retries a refused Claude API request on another model, then resets to our primary model for the user's next message. That looks tidy to me. Does it match what Anthropic shows?**

It doesn't. In Anthropic's Claude Platform example "Retrying a refused request on another model," the conversation stays with the second model once the retry has gone there. The pattern is to detect the refusal (a declined request) in application code, send the request to a second model, and keep the conversation on that model.

To follow it, the pull request should remember which model took over that conversation and send the later turns to it. Switching back to the primary model after a single answer drops the example's final step.